The head of enterprise sales names six big deals and asks who was on each of them. For 10 or fewer named opportunities, the roi-attribution skill in Common Room's partner-built Claude plugin uses path B, an outcome-first spot check. Its first step finds the contacts and works even without action logs.

Claude calls `list_objects` for Contact with nested filter groups, outlined here:

```
group, target: "Object", Opportunity Contact Role cot_
  group, target: "Object", Opportunity cot_
    stringFilter objectName eq <opp name>
```

A `cot_` value is an object type id from `commonroom_get_catalog`. Opportunity Contact Role is the junction between contacts and opportunities, and it must be included explicitly, because skipping it returns nothing. For several deals at once, Claude builds an `or` group of these filters, since `stringListFilter` on `objectName` errors.